**Claude Tag API: which statuses go with access errors versus settings errors, and what if I see a code I don't recognize?**

Access errors have status `403`. Settings and channel errors have status `400`, with one exception: `environment_not_found` has status `404`.

Where one status has several causes, the response can carry a specific code in `error.details.error_code`, such as `api_key_scope_missing` (`403`) or `environment_archived` (`400`). If you receive a code that isn't in the documented list, handle it by its HTTP status. Responses with no code at all are also handled by status. The Claude Tag API is a beta for Claude Enterprise organizations, and requests need the header `anthropic-beta: experimental-claude-tag-2026-10-21`.